**What comes back after revoking a Claude API key**

A 200 response to an irreversible key revocation in the Claude API describes the key itself. In the example body, that description covers `id`, `name`, `key_type` and `partial_key_hint`, the timestamps `created_at` and `expires_at`, the nested `created_by`, `principal` and `scope`, plus `status` and a `type` of `"api_key"`. This body is an `APIKey` object, the return value of Revoke API Key. An excerpt:

```json
{
  "id": "apikey_01BcDeFgHjKmNpQrStUvWxYz",
  "key_type": "user",
  "name": "Developer Key",
  "partial_key_hint": "sk-ant-api03-R2D...igAA",
  "type": "api_key"
}
```